How does a company take Model Context Protocol (MCP) and Claude Code from first exploration all the way into production? David Cramer, who co-founded Sentry and serves as its CPO, answers that for his own team: how decisions were made, which architecture choices were taken, how the team was brought on board, what got in the way, and what changed in productivity and code quality. He tells this story in the on-demand claude.com webinar "Building with MCP and Claude Code: Sentry's 0 to 1 Story."